**Closing all breakout rooms from a macOS app**

Ending every Zoom breakout room at once from a macOS app is a host-only action, performed with `requestCloseAllBreakoutRooms`. The same Objective-C object joins a room through `requestJoinBreakoutRoom:` and leaves one through `requestLeaveBreakoutRoom`. According to the Zoom plugin's breakout rooms reference for the macOS Meeting SDK, that object comes from the meeting service's `getBreakoutRoomsController` and is a `ZoomSDKBreakoutRoomsController`, named `boController` here.

```objc
// Close all rooms (host only)
[boController requestCloseAllBreakoutRooms];
```